# Case Example: Claude in the Cox Communications B2B Sales Funnel

**Setting.** Cox Communications serves six million customers over a fiber-powered network that reaches roughly 12 million homes and businesses. It is a family-owned company and the third-largest US cable provider. Anthropic's June 25, 2026 Q&A with the company calls it the largest privately-held telecom company in the US and lists Accenture and AWS as partners.

**Starting capability.** President Mark Greatrex traced the company's readiness for AI to earlier work. When he arrived as chief marketing and sales officer, Cox had a big focus on data, marketing and sales science, and return on investment. It went on to apply machine learning to network management, real-time decisioning for revenue growth, and retention. Greatrex said this built the capability to embrace AI early.

**What was built.** Eric Pace, Head of AI, described a set of multi-agent systems aimed at the business-to-business (B2B) marketing and sales funnel. Claude, accessed through Amazon Bedrock, backs every one of them. They address three areas:

1. Lead validation and enrichment.
2. Campaign creation and brief execution.
3. Seller enablement.

**Status in June 2026.** Pace said these systems were running in production and starting to scale.

**The layer above.** Cox was also building a further system on top of those. Pace called it "our most ambitious piece" and described it as an agentic system able to take a whole sales segment from the first signal to a closed order. He spoke of it as work in progress, in contrast to the funnel systems already in production.